**Reaching a site that no plugin covers**

Sometimes the website you need during Claude Science work falls outside every plugin's coverage, so adding a plugin won't help. What to do next depends on your Claude plan. Team and Enterprise members bring the request to an Owner. Subscribers on Pro, Max, or Ultra open **Settings > Capabilities** and search there for the option named allowed websites or allowed domains. Claude Science is currently a beta.